**So I've added cache control to my Claude requests in Java and everything runs fine, but honestly I can't tell whether it does anything. How do I check?**

Look at the usage figures on the response. With the Claude Java SDK, `response.usage()` exposes two prompt caching counters: `cacheCreationInputTokens()` for input tokens involved in creating the cache, and `cacheReadInputTokens()` for input tokens read from it.

```java
Message response = client.messages().create(params);
System.out.println("created: " + response.usage().cacheCreationInputTokens());
System.out.println("read: " + response.usage().cacheReadInputTokens());
```

Print both for requests that share the content you marked with `CacheControlEphemeral`. A cache hit shows up in the read counter, which gives you direct evidence in place of guessing from a request that merely succeeded.